**Q: I've been using Claude Code for a while and always thought `file-history` was purely undo data for edits. A colleague says `.env` files can land there. True?**

Your colleague is right for v2.1.359 and later. The main job of `~/.claude/file-history/<session>/` is what you describe: it stores snapshots of files taken before Claude changed them, which Claude Code uses for checkpoint restore. From v2.1.359 on, the directory also receives copies of some gitignored `.env` files from worktrees that were removed.

Like the other session data under `~/.claude`, these files are plaintext. Claude Code deletes them once they are older than the `cleanupPeriodDays` retention setting, whose default is 30 days.